`mcp__claude_ai_Apollo_MCP__apollo_organizations_bulk_enrich` handles the third step of the `/apollo:prospect` skill in the Apollo plugin for Claude Code and Cowork. The skill gives it the domains of the top 10 results from the preceding company search. Enrichment reveals revenue, funding, headcount and firmographic data, and the skill uses that information to help rank the companies.